**I've run paid search for years, and I assume the "OG for Google Ads" plugin for Claude only produces reports. Is that right?**

No, its listing describes changes to the account as well as analysis. According to the Claude marketplace listing for "OG for Google Ads: Manage, Audit & Report", the plugin can audit a Google Ads account, show which search terms waste budget, research keywords and check conversion tracking. The same listing says it can add negative keywords, create campaigns and ads, and change budgets and bids. A user could, for example, ask which search terms are wasting budget and then ask the plugin to add negative keywords. The listing says these tasks are done on the live Google Ads account, in plain words.